# Code review: tool handling and teardown in a TypeScript MCP client

A teammate is writing a Model Context Protocol (MCP) client in TypeScript that passes tool calls from Claude to an MCP server. The draft's tool step, inside a loop with no turn limit, reads:

```typescript
const result = await this.mcp.callTool({
  name: toolUse.name,
  arguments: toolArgs,
});
toolResults.push({
  type: "tool_result",
  tool_use_id: toolUse.id,
  content: toolResultContent(result),
});
```

Here `toolResultContent` is the client's own helper that converts the result into message content.

**Comment 1: tool failures go unnoticed.** A failing MCP tool hands back a result and throws nothing. Please read `result.isError` and add `is_error: result.isError === true` to the block.

**Comment 2: the loop is unbounded.** Add a cap such as the MCP tutorial client's `MAX_TOOL_TURNS`. With it, a query that never settles still comes back to the user.

**Comment 3: `stop_reason` is never read.** That field reports why Claude stopped. Without the check, a truncated or refused reply passes as a finished one.

**Comment 4: nothing closes the connection.** Hold it open while the server is needed, handle the server disconnecting, and always close it at the end. A `finally` block that calls this method does the job:

```typescript
async cleanup() {
  await this.mcp.close();
}
```

**Comment 5: tool name validation.** You may validate names against MCP's specified tool name format. Make sure the validator is no stricter than that format, because a conforming name should not fail validation by a client.

**Comment 6: security.** Keep the API key in `.env`, validate the server's responses, and be cautious with tool permissions.